Suppose a restaurant's Go ordering assistant lets Claude reorder stock, and the head chef turns down a purchase of saffron. The developer wonders whether she must build a rejection message by hand, and whether the order might slip through.

Neither is the case in the beta tool runner of the Claude API's Go SDK (`BetaToolRunner`). When the approval check at the top of a handler returns an error, that error goes back to Claude as a `tool_result`, the block carrying a tool's outcome, with `is_error: true`. The work below the check never runs.

```go
if !approved(input.Item) {
    return anthropic.BetaToolResultBlockParamContentUnion{}, fmt.Errorf("denied by the user: %s", input.Item)
}
// the purchase code follows
```

Here `approved` is her own function. It must be safe to call in parallel, because handlers for one turn run concurrently. She also keeps `MaxIterations` set to bound the loop.